**Q: We clear old tool results and thinking to keep Claude conversations small. Safe to leave that on after adding the advisor tool?**

Check both settings. Context editing's `clear_tool_uses` is not fully compatible with blocks from the advisor tool (beta).

For `clear_thinking`, any `keep` value other than `"all"` shifts the transcript quoted to the advisor each turn, causing advisor-side cache misses. Cost rises, and advice quality is unaffected. Set `keep: "all"` to keep that cache stable.

Defaults matter when thinking is on and `clear_thinking` isn't configured. Haiku models through Claude Haiku 4.5, Sonnet models before Claude Sonnet 4.6 and Opus models before Claude Opus 4.5 default to `keep: {type: "thinking_turns", value: 1}`, which triggers the misses. Claude Opus 4.5 and later, Claude Sonnet 4.6 and later, Claude Haiku 5.5, Claude Fable and Claude Mythos keep all turns.